Why the tool-result turn can be `None`

Code that copies the conversation while iterating the Claude API's Python beta tool runner (created by `client.beta.messages.tool_runner(...)`) must test the tool-call response before appending it. On some continuing turns the value is `None`, which means there is no matching `tool_result` user turn to record and the history gains only the assistant message. That outcome belongs to paused turns, the ones whose `stop_reason` is `pause_turn`.

```python
tool_turn = runner.generate_tool_call_response()  # None on a paused turn
if tool_turn is not None:
    mirror.append(tool_turn)
```